**`tags.claude_apps[cost_code]`: value rows, the no-value row and unknown values**

With the `tags.claude_apps[cost_code]` grouping, the Usage and Cost Analytics API returns a row for each tag value that has usage or cost, and one more row for usage with no value. Careful tagging doesn't empty that extra row, since some cost has no tag value even for a member who tags all their work. A value that starts with `anthropic:unknown` isn't one of the tag's values either. The grouping is part of a beta for eligible Claude Enterprise organizations.